**Before upgrading the MCP tunnel stack in Claude Enterprise, I want to record exactly which build we're moving to. What does Anthropic list for each release?**

Releases of the tunnel stack for Claude Enterprise are listed with versions and digests, so your change record can name both.

For the upgrade itself, plan two sets of outbound connections, all on TCP 443. Helm, cluster nodes, and Docker reach `us-docker.pkg.dev`, or your own registry mirror, during an install or upgrade. The cosign tool, which is used for verification before an install or upgrade, needs `us-docker.pkg.dev` and `tuf-repo-cdn.sigstore.dev`. No inbound firewall rules are required for the stack, though it does need DNS.